Anthropic's Founder's Playbook claims that "In 2026, a good idea gets founders further than ever." The guide, which is about building an AI-native startup, attributes this to agentic coding, in which an AI agent carries out the programming work. By its account, agentic coding compresses what used to take a team of engineers into work that a founder can ship themselves.